**The Claude API schedule and why it may not apply on Google Cloud**

The Claude API schedule covers model lifecycle dates on the Claude API, and it can't be relied on for Claude Models on Google Cloud (Google managed). Google sets the lifecycle dates for the models this offering serves, so they can differ from that schedule. A model's current retirement date is published on Google Cloud's "Anthropic Claude models on Agent Platform" page. For definitions of Deprecated and Retired, see Anthropic's Model deprecations page.